**Migration note: moving a browser agent from Microsoft Foundry (hosted on Azure) to Claude Platform on AWS**

*Context.* Our agent fills in supplier order forms with the browser use tool, which gives Claude members such as `navigate`, `read_page`, and `left_click` that our own browser automation executes. It currently runs on Claude Sonnet 5.5.

*Models before the move.* On Microsoft Foundry (hosted on Azure), browser use is available through the Messages API for seven models: Claude Haiku 5.5, Claude Sonnet 5, Claude Sonnet 5.5, Claude Sonnet 5.6, Claude Opus 4.8, Claude Opus 5, and Claude Opus 5.5.

*Models after the move.* Claude Platform on AWS offers the tool through the Messages API for those same seven models and four more: Claude Opus 5.6, Claude Fable 5, Claude Fable 5.1, and Claude Fable 5.2. Claude Sonnet 5.5 is on both lists, so the move does not force a model change.

*What the move does not add.* Claude Platform on AWS lists no Claude Mythos model for browser use. Trying Claude Mythos 5.2 or Claude Mythos 5.1 on AWS would mean looking at Amazon Bedrock (bedrock-runtime), which lists both.

*Data handling, for the record.* The browser use tool is eligible for zero data retention (ZDR), subject to restrictions on Covered Models, and it is not HIPAA eligible. Those terms are stated for `/v1/messages` requests that use the `browser` toolset.

*Decision.* Keep Claude Sonnet 5.5 for the cutover, then evaluate Claude Opus 5.6 and Claude Fable 5.2, which Foundry hosted on Azure does not list.